"Can we switch it on for the five designers only and see how it goes?" The question comes from a manager at a ceramic tile maker, and it lands on the developer who administers the company's Claude Enterprise organization. "It" is encrypting with the company's own Azure Key Vault key.

On Claude Enterprise this is called a customer-managed encryption key (CMEK), and a five-person trial inside the live organization is not possible. CMEK applies organization-wide, and adding the key turns off or changes some features for every user, not just a test group. The step also can't be undone: the key can't be removed or replaced later, and if it is deleted, Anthropic can't recover the data it protects.

To evaluate CMEK before committing, the developer uses a separate organization, adds a key there, and leaves the tile maker's main organization untouched until the decision is made.